`email_address` under `actor` is where Claude Enterprise Analytics API per-user usage and cost reports put a user's email on Anthropic API version `2026-10-21`; `actor.email` is no longer returned. Activity summaries moved too, from `summaries` to `data`. Neither removal produces an error, and newer SDK and `ant` CLI releases send this version by default. The Claude Enterprise Analytics API is distinct from the Usage and Cost Analytics API, although the two share the `.analytics` accessor in the SDKs.